**A run stopped in the middle of a stage**

Imagine the agent stops a workflow run while its "Reconcile the findings" phase is still in progress. In the Claude Managed Agents beta, where phases are the named stages of an agent-written program's run, that phase is not left dangling: the end of the run closes it ahead of `workflow_run.status_ended`. A green check mark would be unjustified, though, since nothing in the closing event says the work was done. That closing event is `workflow_run.phase_ended`.